**Drift in the API lifecycle, and Postman's response**

Building, testing, documenting and maintaining an API remains manual and fragmented work, according to Anthropic's case study of Postman, the platform for building, testing and managing APIs. A developer handling one endpoint typically has four separate jobs: writing tests, generating documentation, updating the OpenAPI spec, and keeping all of it in sync with Git. A change upstream can ripple through the rest.

Multiplied across thousands of endpoints in an enterprise, this manual workflow produces *drift*. Documentation falls out of date, tests don't match, and standards get applied inconsistently.

The time cost has been measured. In Postman's 2025 State of the API report, 69% of developers were found to spend more than 10 hours a week on API-related work. Testing, development and documentation consumed the most time.

Postman decided against bolting AI onto individual tasks. It set out to build an AI-native experience that had full context of a developer's workflow and could act across the entire platform. The backdrop to this effort is that AI agents are becoming primary consumers of APIs alongside human developers.

Agent Mode, Postman's Claude-powered assistant, follows that design. Unlike a generic chatbot attached to a developer tool, it works with the whole workspace in view: collections, environments, tests, API history, and the underlying code in native Git and filesystem workflows. Postman CEO Abhinav Asthana said that by using context from existing collections, "developers reduce manual work while maintaining organizational standards and quality."